**Q: I've managed accounts for years and people argue over cost per result, cost per closed job and return on spend. How does Anthropic's ad-manager skill weigh them?**

A: The diagnostics reference of the ad-manager skill, part of the Small Business plugin, gives each a role and a condition. Cost per result is "the working number," but it is meaningful only if the result is defined the same way across campaigns. Cost per closed job is "the number that matters," though it needs data from a CRM (customer relationship management system) and is often unavailable. Return on spend, which is revenue divided by spend, applies only to commerce with reliable purchase tracking.